**Rebuilding assistant messages between tool calls**

Some applications keep only the tool call from Claude's reply and reconstruct the rest before sending the tool's result. When that reply contained reasoning, reconstruction is risky: a block rebuilt without its signature fails with the 400 error below, and one placed in a `user` message is rejected as well.

```text
messages.{i}.content.{j}.thinking.signature: Field required
```

The dependable approach is to resend the blocks from the response itself as the exchange goes on. On the Claude API this combination is called thinking with tool use: Claude reasons within the tool loop, and the application passes its thinking blocks back.